**Repeating a keypress up to 100 times in the Claude API**

One keypress call in the Claude API's beta computer toolset can press the same key anywhere from 1 to 100 times. The count goes in `repeat`, an optional field that is a number or null and defaults to 1. Which key or key-combination gets pressed is stated by the string `text`. Both fields belong to `BetaComputerKeyInput`, the input of the action named `key`. Pressing the Down key twenty times takes this input:

```json
{ "text": "Down", "repeat": 20 }
```